**Some developers say Claude Code is "limiting sign-in attempts", and others see "Too many attempts" in the browser. Which Claude apps gateway setting does each mean?**

From v2.1.274, each per-IP sign-in limit has its own message:

- `The gateway is limiting sign-in attempts right now` appears in Claude Code and means the `rate_limits.device_authorization` limit on sign-in starts was reached.
- `Too many attempts came from your network` appears on the gateway's verification page and means the `rate_limits.device_verify` limit on code submissions was reached.

You don't have to rely on user reports alone. Whichever limit is hit, the Claude apps gateway logs a `sign-in refused` line that names the setting to change.